Luis, an IT manager at a construction company, hesitates over each Claude Enterprise configuration choice. He wants to know his options, and above all he wants to know how painful a reversal would be in a few months.

The Claude Academy course "Deploying Claude Enterprise with Confidence" is built around those questions. Every decision lesson follows the same three steps:

1. Your decision
2. The choices you can make
3. If you change this later

The pattern repeats across the course's decision lessons, which cover Structure & Identity, Access, Governance, Spend, and Visibility. Luis can read the second step to see his options and the third to weigh what changing his mind would cost, then record the choice in the course's work-along companion.